**A code reviewer flags an "inconsistent" filter**

During review of a staffing agency's reporting library, Tomás sees one date filter written with brackets while all the others use dots, and proposes a search-and-replace to make them match.

The difference is correct. Range filters, the lower and upper bounds on a field, take a dot across the Claude Compliance API, and the bracket form fails with a 400 `invalid_request_error` for an unknown query parameter. The Safety Cases API is the exception, and its range filters use brackets. Array filters, which accept several values, end in `[]`.

| Filter kind | Example |
| --- | --- |
| Range, Compliance API generally | `created_at.gte` |
| Range, Safety Cases API | `updated_at[gte]` |
| Array | `activity_types[]` |

The library should keep brackets for Safety Cases range filters and dots elsewhere, checking names against each endpoint's Compliance API reference page.